**Turning on a beta feature of the Files API from an SDK**

Using a Files API feature that is still in beta takes two steps in an Anthropic SDK: make the call through the beta namespace, and pass that feature's beta. The place for the beta depends on the language. With Java's `client.beta().files()` it is `.addBeta()`, and with Rust's `client.beta().files()` it is `.add_beta()`. For `client.Beta.Files` in C# and Go it is `Betas`. Python, TypeScript and Ruby (`client.beta.files`) and PHP (`$client->beta->files`) all use `betas`.